**How openshell-policy learns which rule allowed a request**

To know which policy rule let an agent's tool reach a host, something has to report each network decision along with the rule behind it. In the openshell-policy reference in anthropics/claude-quickstarts, that report comes from the supervisors of the NVIDIA OpenShell sandboxes, which send OCSF events to the gateway, one line per decision. A connection looks like this:

```
NET:OPEN [INFO] ALLOWED /usr/bin/curl(58) -> example.com:443 [policy:curl_example_com_get engine:opa]
```

An HTTP request begins with `HTTP:GET [INFO] ALLOWED GET` followed by the URL. The closing `[policy:... engine:...]` token carries the rule name. This format is OpenShell's one-line shorthand.